**Q: Who pays when someone DMs Claude in Slack? I assumed it all lands on the company.**

Not always. With Claude Tag, one-to-one DMs are a separate surface from channels, and the answer depends on who is writing and in what kind of DM.

- **One-to-one DM from a member who has connected a Claude account:** the conversation runs on that member's own account.
- **One-to-one DM from a member who hasn't connected a Claude account:** the work can bill to your organization.
- **Group DM with Claude:** the work bills to your organization.

So your assumption holds for group DMs and can hold for members without a connected account, but a connected member's private DM with Claude uses that member's account.